A newsroom researcher has Claude draft briefs from long council reports, then spends an hour hunting through each report to see where every statement came from. The technique that fits is citing back to the document, one of the basic steps for reducing hallucinations (answers the document doesn't back up) in Claude Academy's Introduction to Evals course. She instructs the model that, after it answers, it must find a quote that supports each claim and take back any claim it can't support. A person can then check every claim that's left, because each one has its quote. The order sets this apart from quoting before answering, where the supporting sentence is pulled out first. With citing back, the answer comes first and the quotes and retractions follow.